# Plan review: a threat-investigation assistant

A colleague submitted a plan for an assistant that helps analysts investigate indicators of compromise (IOCs). The review comments point to Claude Cookbook recipes that cover each line.

> Query one intel feed and paste the raw answer.

Compare this with "Threat intelligence enrichment agent" (April 2026). That agent queries multiple threat intel sources on its own, cross-references the findings and maps them to MITRE ATT&CK. Its output is a structured report for SIEM and SOAR integration.

> One agent on Claude Managed Agents holds every tool.

Consider per-role tool scoping. "Multiagent: coordinate a specialist team" (May 2026) configures a coordinator through the `multiagent` field and gives scoped toolsets to a web-search researcher, a file-reading librarian and a rules-based pricer. Its task is a sales proposal, and the coordinator consults an advisor entry before writing. See its coverage of `thread_created` and `thread_message_received`.

> Search past cases in MongoDB Atlas with vector search only.

Vector search is one of four retrieval patterns in "Fraud Review Agent with MongoDB Atlas and Claude Managed Agents" (June 2026). Full-text search, reciprocal rank fusion and `$graphLookup` are the others, and all four are written as liftable building blocks.

> Analysts restate their report preferences every time.

Attach a Memory store. As "Build agents that remember your users" (April 2026) shows, it lets a Managed Agent learn preferences and recall them across multiple interactions.

> Alternative: use the Claude Agent SDK and rebuild the image when we move to Kubernetes.

"Hosting your agent" (May 2026), an Agent SDK recipe, takes a research agent through Docker, Modal and Kubernetes with one container image and one HTTP interface at every tier.